`"error"` is the value of `prefix_mismatch_behavior` meant for testing code that relays Claude API requests. With it, the prefix-check error appears on every model with preserved thinking. The prefix check is what a request fails when a changed system prompt, tool list or earlier message has invalidated the thinking after it. Authors of libraries, proxies and gateways can run conversations under this value to find rewrites that break their callers' history.